**Our tunnel is live and synced by Argo CD. How do I roll out a forward proxy in the Helm chart?**

Start by turning off automated sync in Argo CD, and leave it off until you've verified the result on the running stack. Then merge the address into `values.yaml` in two places, one for the setup component and one for the tunnel client of your Claude Enterprise MCP tunnel:

```yaml
setup:
  extraEnv:
    - {name: HTTPS_PROXY, value: "http://proxy.example.corp:3128"}
tunnel:
  client:
    extraEnv:
      - {name: HTTPS_PROXY, value: "http://proxy.example.corp:3128"}
```

Where a key such as `tunnel` already exists in your file, add to it instead of repeating it. Keep credentials out of the address.